**Who actually owns a Linked billing connection? And does approving a second time break it?**

The customer's whole Claude organization owns it, not the person who clicked approve. Linked billing is the Claude Platform OAuth beta feature that lets that organization pay for usage through your app, and the connection stays in place if the approver leaves. A second approval doesn't unlink anyone. When the customer approves again with other scopes, the old connection ends and a new one replaces it, so the customer stays linked. Anthropic sends the customer no email about that replacement.